Dana, an operations analyst, asked Claude for a plugin whose hook runs a small script and whose local MCP server lives in the plugin folder. She wondered how those files should be located, since the folder on her laptop has a path that is specific to her machine.

The create-cowork-plugin skill, part of the cowork-plugin-management plugin in Anthropic's knowledge-work-plugins repository, tells Claude to use the variable `${CLAUDE_PLUGIN_ROOT}` for every path from one part of a plugin to another in hooks and MCP configs. Script paths in `hooks/hooks.json` and local server paths in `.mcp.json` both use it. Absolute paths are never hardcoded. The skill's best practices list the same rule under the heading of portability.